**Q: How does the road trip planner decide when to throw away partially streamed text?**

The road trip planner quickstart (`anthropics/claude-quickstarts`) streams previews from a Claude Managed Agent session, and it treats them as speculative. The SDK accumulator builds a snapshot of the reply from those previews, and three rules govern it:

- When the buffered `agent.message` with the same id lands in the event log, the snapshot retires.
- An orphan `event_delta`, which shows up when the client attaches in the middle of generation, is dropped.
- When a `span.model_request_end` event arrives with an error, the open snapshot is discarded.

The quickstart's CLAUDE.md lists these rules among the invariants to preserve when editing the app.